Diego's engineering assistant should pick up his team's issue-tracker tools, offered through a Model Context Protocol (MCP) server, only when a conversation turns to bug reports. He plans to hand over the toolset at that moment and assumes the server gets registered along with it.

It doesn't. In the Anthropic Ruby SDK's beta tool runner (`client.beta.messages.tool_runner`), `#add_tools` adds tools mid-conversation by sending the change as a message, and it accepts an `mcp_toolset` definition. That definition also needs its server in `mcp_servers:`, and `#add_tools` doesn't change `mcp_servers:`.

Diego therefore has to make sure the issue-tracker server is listed in `mcp_servers:` himself, separately from the `#add_tools` call that sends the `mcp_toolset` definition. He also has to pass `betas: ["inline-tools-2026-09-15"]` to `tool_runner`, because the runner doesn't add that beta for him.